A test job sharing an issuer with the real back end could authenticate as a Linked billing (beta) app if its token happens to fit the app's criteria. Anthropic's authorization server, `auth.claude.com`, takes every matching token from the chosen identity provider. Tightening the criteria as far as the back end permits closes that gap. The controls for doing so in the Claude Console are the claim conditions in **Advanced match options** and the **Subject pattern** applied to `sub`.